`permissions.denyInsteadOfPrompting` changes how Claude Code treats a tool call that would wait on a permission prompt: the call is denied instead. The purpose is to let a session that nobody is watching keep working. Its scope is limited to user settings (`~/.claude/settings.json`) and the managed settings an organization deploys; project (`.claude/settings.json`) and local (`.claude/settings.local.json`) files are not in its scope.